During a breach drill, an incident commander at a retailer kept pausing to paste logs into a document while a decision about isolating a server waited. She wants a cleaner split of who does what. Anthropic's post "Preparing your security program for AI-accelerated offense" divides the work between models and people. In an active incident, models should take notes, capture artifacts, pursue parallel investigation tracks, and draft the postmortem and root-cause analysis. Humans should make the containment calls, the disclosure calls and the customer-comms calls. The principle the post states is that human decision speed during an incident should never be rate-limited by tasks better handed to an AI, such as evidence collection or write-ups. Under that split, the commander decides about the server while a model handles the logs.